**Telling Claude where the pointer is**

After a mouse move in a computer use session, the pointer's location can be requested from your application. The expected answer is brief text, such as `X=512, Y=384`, and its values are screenshot pixels. That matters if you downscale screenshots, because the reported position belongs to the screenshot's pixel space rather than the real display's. The request itself has the empty input `{}` and comes from the `cursor_position` member of the `computer_toolset_20260801` toolset.